**Q: Do I have to type everything out from memory during law-student setup?**

No. The pacing rules in the `cold-start-interview` skill, part of the `law-student` plugin in Anthropic's anthropics/claude-for-legal repository, tell Claude to assume the answer exists somewhere. When a question covers information that is probably already written down, Claude should prompt for a link or a paste before asking you to type it from memory.

For anything longer than a sentence, the default ask is "Paste a link or a doc, or give me the short version." The skill gives its reasoning in one line: "An interviewer who makes people re-type what they've already written has failed the first job of an interviewer."